The fields of a Security posture response from Claude Platform's Compliance API are all present every time. Where there is no value, the field appears with `null`:

```json
"setting_name": null,
"current_value": null
```

Time fields such as `evaluated_at` vary in one respect: the seconds carry either six fractional digits, as in `2027-02-09T09:00:02.417305Z`, or none at all. Parse these values into times before comparing them, and do not compare the raw strings.